Suggestions from a drugstore chain's prototype assistant arrive as loose chat text: "lower the sunscreen a little, reorder more lip balm." Staff copy them into a ticket by hand and lose track of which idea is which.

Claude for commerce, an open-source reference blueprint, gives such proposals a fixed form in its merchant agent, the agent that supports store operators. Any write it proposes becomes a staged change. That covers listing updates, price changes, inventory actions, promotions, and campaigns.

A staged change has two properties that solve the copying problem. It carries an ID generated by the server, and the operator sees it as a preview card before anything is applied. The sunscreen price and the lip balm reorder would show up as staged changes for review, and neither goes live until a person approves it outside the conversation.